The Server-to-Server OAuth token response shown in the Zoom plugin's authentication reference, in Anthropic's knowledge-work-plugins repository, is a JSON object with three fields:

```json
{
  "access_token": "eyJ...",
  "token_type": "bearer",
  "expires_in": 3600
}
```

In this example `access_token` holds the token (abbreviated as `eyJ...`), `token_type` is `"bearer"`, and `expires_in` is 3600. Server-to-Server OAuth is Zoom's method for server-side automation without user interaction.